Solar installers use a proposal assistant whose shading simulation runs for minutes. The developer treats the pause mechanism as plumbing and adds it only once a simulation starts. Cached prompts vanish at that moment, and the app's own size estimates come out low.

With async tools on the Claude Messages API, that mechanism is the wait tool, which Claude calls when it has nothing else to do or say until a result arrives. It is an entry in `tools`, which has three consequences:

- Adding it changes `tools` and invalidates the prompt cache, so declare it on the first request.
- Token counting includes it, so count the request with the entry present.
- Forced tool use covers it. Where the model and the thinking setting allow forced tool use, a `tool_choice` of `any` can pick the wait tool, and a `tool_choice` of `tool` can name it.